**Tuning the first-turn wait for MCP servers in non-interactive sessions**

MCP servers may still be connecting when a non-interactive Claude Code session reaches its first turn, and a default first-turn wait covers that gap. To substitute your own duration in milliseconds, set `CLAUDE_CODE_MCP_STARTUP_WAIT_MS` on v2.1.274 or later. Zero skips the wait, except for certain servers that hold on to their own wait whatever number you give. Within a self-hosted environment, the length of the wait is the only thing affected.

```json
{
  "env": {
    "CLAUDE_CODE_MCP_STARTUP_WAIT_MS": "0"
  }
}
```